Claude was selected for Seer, Sentry's AI debugging agent, after Sentry evaluated multiple AI models, and security weighed heavily in the decision. Running Claude through Vertex AI let Sentry minimize the data shared outside Google Cloud. Indragie Karunaratne, Sentry's Senior Director of Engineering, AI/ML, said: "We were able to preserve data residency for our customers and avoid having to add a new subprocessor by using Claude through Vertex AI."